**`read_page` output and its bracketed references**

`read_page` is a member tool of the Claude API's browser use tool (`browser_toolset_20260801`). Its result is text that lists page elements, each followed by a reference in square brackets:

```text
link "Docs" [ref_1]
button "Search" [ref_2]
```

Your application produces this text when it runs the call. A model such as `claude-opus-5-6` can later pass one of the references as a click target, for example `{ "type": "ref", "ref": "ref_2" }` in a `left_click` call for the Search button.